`GET /v1/organizations/plugins/{plugin_id}/shares` in the Claude Enterprise Plugins API lists who the owner of a member-owned plugin has shared it with. Results are ordered by `granted_at` descending and can be filtered by `target_type`. A share's target is every member (`organization`), a group (`rbac_group`), or a named member (`organization_member`). The endpoint requires an Enterprise Admin API key with the `read:plugins` scope.